# One Bundle, many places: how shared instructions behave in Claude Tag

In the Claude Tag API, a beta available only to Claude Enterprise organizations, a Bundle is a named set of access (connectors, repositories, plugins, credentials, domains) with optional instructions for Claude. An administrator attaches it to Slack channels or workspaces so that Claude can work with a team's tools there.

A Bundle's instructions belong to the Bundle itself. They are stored apart from the instructions that a channel or workspace has of its own, and there is exactly one text for all attachments. If Support tools is attached to three channels, all three receive the same wording, and an edit made with one channel in mind reaches the other two as well. Guidance meant for a single channel or workspace goes in the Claude Tag settings.

The Python SDK replaces the text through the Bundle's `update` method. The new text has to follow the rules for Bundle instructions, and the Enterprise Admin API key in `ANTHROPIC_API_KEY` needs the `write:claude_tag` scope:

```python
client = anthropic.Anthropic()

bundle = client.beta.organization.claude_tag.bundles.update(
    "capp_011CZkZjLP1cWxj5EtMmdgbq",
    instructions="Look for an open issue before you file one.",
)

print(bundle.instructions)
```

What comes back is the Bundle, so `bundle.instructions` shows the stored text. Removing the instructions entirely uses the same call with an empty string as the value of `instructions`.

Timing matters after an update. The new wording reaches only those sessions that begin once the update is done. A session that was already running when the request was sent does not receive it, so a check of the change should use a newly started session.